**Two bugs with one cause**

Two bug reports are open on a climbing-gym membership bot. In one, handing the app's existing `httpx` client to the Claude client raises a `TypeError`. In the other, a tool that patches `httpx` records every outgoing call except those to Claude.

Both come from the same fact. The Anthropic Python SDK sends its requests with `httpx2`, a fork of `httpx` that is API-compatible but is a separate package. The `http_client` argument must be an `httpx2` client, and patches applied to `httpx` don't see the SDK's requests by default.

For the first report, pass `DefaultHttpxClient`, which also preserves SDK defaults such as timeouts and connection limits:

```python
from anthropic import Anthropic, DefaultHttpxClient

client = Anthropic(http_client=DefaultHttpxClient())
```

For the second, call `httpx2.alias_httpx()` once at startup, before anything imports `httpx`. From then on, `import httpx` resolves to `httpx2` for the whole process.